Measuring how spend changes once chat and Claude Cowork are combined as unified Claude requires a starting figure to compare with. A Claude Enterprise admin can take that baseline from what the account already holds about how members use Claude today. It is visible in Analytics and on the Usage page, and it can also be moved into tools the organization runs itself. This existing record is the account's usage and spend data.